A classifier rerun in Claude Approvals, started with `@claude approvals rerun <classifier>`, doesn't necessarily set aside the result that already exists. The earlier answer from Code Review or a custom classifier can keep counting until the new answer arrives. As a result, a pull request whose **Claude Approvals** check is passing can merge before the rerun finishes.